**`PermissionResultAllow` with answers (Claude Agent SDK, Python)**

`PermissionResultAllow` is the Python allow result of the `can_use_tool` callback in the Claude Agent SDK, and it is also how answers to `AskUserQuestion` (Claude's clarifying questions) are returned. Its `updated_input` carries the original `questions`, which tool processing requires, plus the `answers`:

```python
return PermissionResultAllow(
    updated_input={
        "questions": input_data.get("questions", []),
        "answers": {
            "How should I format the output?": "Summary",
            "Which sections should I include?": ["Introduction", "Conclusion"],
        },
    }
)
```

TypeScript returns an object with `behavior: "allow"` and an `updatedInput` holding the same two fields.